An open-source maintainer, Farid, runs several background agents in Claude Code while he reviews pull requests. When a notification arrived, he often couldn't tell whether the agent had really finished, had taken his last-minute instruction into account, or had been cut off.

Claude Code 2.1.299 (October 14, 2026) improved background agent notifications to spell out three situations. They say when an agent:

- is only waiting on its own background work
- got a message too late for its result
- was stopped by a usage limit

Each one tells Farid something different. A waiting agent still has work outstanding. A message that came too late means the result doesn't reflect what he sent. A usage-limit stop means the agent was halted by the limit. On 2.1.299 or later, he reads the notification before trusting the result.